Patrons of a library's research assistant, built on the Claude API, mostly care how soon the first words appear. The head librarian agrees to optimize that, on one condition: the complete reading list must not take longer than it can tolerate at the desk.

A measured latency search, which compares many latency changes on the project's eval, has a place for her condition. The first of its decision rules names the wait being optimized and the percentile at which it is read. Any limit on a second wait that the user watches, here the time to the finished list, is written into that same rule before comparisons begin.

The limit is held to the same test as the quality bar, so a setup that starts talking sooner must also pass that test on the second wait.